**Why Bedrock can reject a Claude Opus 5.6 request**

Amazon Bedrock rejects requests to Claude Opus 5.6 when the account has data retention turned off and isn't confirmed for zero data retention. The reason is that Claude Opus 5.6 is a Covered Model: one that requires 30-day data retention unless you qualify for zero retention. Make sure that you satisfy this condition before sending anything to a Covered Model through `bedrock-runtime`. To turn on 30-day retention, follow the instructions on the model's card among AWS's Anthropic model cards.